Clause-by-clause analysis comes fourth, not first, when Claude reviews a contract under Anthropic's Legal Productivity Plugin. Three steps precede it: Claude accepts the contract, then gathers context from the user, then loads the organization's contract review playbook. Only after those does the analysis of individual clauses begin. This sequence is the start of the workflow defined by the plugin's review-contract skill.